A logistics company is building a dispatch assistant on Claude Managed Agents and wants its tools to run on company servers, next to the fleet database. The security lead asks who protects what.

Self-hosted sandboxes (beta), where tool calls execute on your own infrastructure, follow a shared responsibility model. In every environment, Anthropic secures the parts it runs:

- the integrity of sessions and of the work queue
- multitenant isolation
- agent-context minimization

The logistics team takes on the rest:

- hardening the sandbox image and runtime
- controlling outbound network traffic
- storing and rotating the environment service key
- isolating untrusted workloads
- protecting per-session credentials
- limiting the permissions that tools run with
- retaining or deleting logs and session content
- managing the local copies of memory stores

Each item on the second list needs a named owner at the company before launch.